`uitoolkit.joinSession(container, config)` starts a session in the Zoom Video SDK UI Toolkit, using a DOM element as the container. The vanilla JS quick start in the Zoom plugin's `ui-toolkit/web` skill imports the toolkit and its stylesheet, looks up the container, builds a config object and makes the call:

```javascript
import uitoolkit from "@zoom/videosdk-zoom-ui-toolkit";
import "@zoom/videosdk-ui-toolkit/dist/videosdk-zoom-ui-toolkit.css";

const container = document.getElementById("sessionContainer");

const config = {
  videoSDKJWT: "your_jwt_token",
  sessionName: "my-session",
  userName: "John Doe",
  sessionPasscode: "",
  features: ["video", "audio", "share", "chat", "users", "settings"],
};

uitoolkit.joinSession(container, config);
```